**A search-driven pass over a Claude API codebase**

A text search locates most of what a cost estimate needs from request-building code. This shell command covers the parameter names:

```bash
grep -rnE "cache_control|max_tokens|effort|speed|inference_geo" src/
```

| Search term | How to read the result |
|---|---|
| `cache_control` | Each hit is an existing prompt-cache breakpoint. Compare with the `cache_read_input_tokens` and `cache_creation_input_tokens` values in real responses, since only usage shows what caching does in practice. |
| `max_tokens` | Record the value beside the typical length of visible responses. |
| `effort` | No hit is still a finding. The model's own default applies, defaults differ between Claude models, and swapping the model can raise or lower effort by a level without any edit to this setting. |
| `speed`, `inference_geo` | Either one bills the request at a premium over the standard rate. Anthropic's Pricing page has the rates, and other parameters may carry a premium too, so review everything else the request sets. |

Three checks require reading rather than searching.

Open the system prompt and the tool schemas, which together form the request's prefix, and measure them. Follow every interpolated variable: a timestamp or request ID placed there is dynamic content and belongs in your notes.

Look at how the tool list is built. If a single list goes out on all calls, total its schema tokens and identify which request types need only part of it.

Follow each call to its caller. Separate the paths where a user waits for the response from background work that could move to batch processing.